**When does the Security Guidance review run in Claude Tag, and where do the results go?**

Three moments trigger it: when Claude commits, when Claude pushes, and when Claude finishes a reply. At each one, the Security Guidance plugin reviews the code changes in the repository that the session is working in, checking for vulnerabilities such as injection, cross-site scripting, and hardcoded secrets.

Claude then handles the findings in one of two ways. It either addresses them or reports them in the Slack thread. The review applies in channels where the plugin is on, and it doesn't stop the commit or the push from happening.